Schema support in Claude API structured outputs is based on standard JSON Schema, the format used to describe the JSON that Claude should return. That support has two boundaries: Anthropic's documented JSON Schema limitations and its complexity limits. A developer can write the schema directly or describe the structure as a type in an SDK language, such as a Zod schema in TypeScript or a struct in Rust.